The season-tag-plan skill plans and applies seasonal tags for Etsy listings, working on one holiday, with the tags before and after. It is one of five skills in Seasonal Planner for Etsy, a Claude marketplace plugin. Its description says to use it when a seller asks which listings fit a holiday such as Christmas, Valentine's Day, Mother's Day, Father's Day or Easter.